Testers of Kenji's chat app report stacked pop-ups. When a long job asks for their name and they pause to think, an identical dialog opens after every status check.

The server is behaving as designed. Under SEP-2663, the Model Context Protocol (MCP) Tasks Extension proposal (created 2026-04-27, status Final), clients poll a task, the asynchronous handle for a tool call, with `tasks/get`. The `inputRequests` field in the response is effectively a point-in-time snapshot of all outstanding server-to-client requests for that task. If the client polls again before the user has answered, the server includes the same request again, even though the client has already seen it. The proposal advises clients to deduplicate `inputRequests` with the same key for UX purposes. Kenji can remember that he has already shown the request keyed `name` and skip it when it reappears.

The proposal is a historical record, so he should also consult the current MCP specification.